**Monitoring note: an error-rate alert won't catch every lost thinking block on Claude Opus**

Suppose your dashboard counts failed Claude API requests, and your service continues conversations that began under someone else's account. One kind of reasoning loss never reaches that counter.

A thinking block holds Claude's reasoning from an earlier turn, and your code sends it back with the rest of the history. If another account produced the block, and that account is no longer in good standing, the API can drop it. The request succeeds anyway, and the model writes its answer without that block's reasoning.

Contrast this with the prefix check, which ties a block to the `system` prompt, the `tools`, and every earlier message. Change any of them and the block fails the check, so the request can get a 400 error. The `prefix_mismatch_behavior` setting chooses between that error and dropping the failing blocks. An error counter can therefore see a prefix failure, while a good-standing drop produces no failed request to count.

**What to watch instead.** The response's `input_transformations` lists the thinking blocks that the API dropped or let through. Log it for successful requests too.

**Which Opus traffic to include.** Within the Opus family, the good-standing rule applies to requests to Claude Opus 5.6, Claude Opus 5.5, and Claude Opus 5.

**No flag to filter on.** Preserved thinking, which determines the returned blocks a model can use, exists only on select models and has no opt-in. Where a model has it, as Claude Opus 5.6 and Claude Opus 5.5 do on the Claude API, it is always on in the Messages API and in Managed Agents. Filter by model name, and remember that Claude Opus 5 falls under the good-standing rule without being a preserved thinking model.